`MessageCreateParams` is the Anthropic C# SDK type that describes a Messages request to the Claude API. A first call fills in `Model`, `MaxTokens` and `Messages`, then passes the object to `client.Messages.Create` on an `AnthropicClient`. The program brings in two namespaces, `Anthropic` and `Anthropic.Models.Messages`.

```csharp
using Anthropic;
using Anthropic.Models.Messages;

var client = new AnthropicClient();

var message = await client.Messages.Create(new MessageCreateParams
{
    Model = Model.ClaudeOpus5_6,
    MaxTokens = 1000,
    Messages =
    [
        new UserMessageParam { Content = "What makes bread rise?" },
    ],
});
```